Svetlana is planning one unusually long Claude Code session to migrate a large codebase. For this session she wants a different point at which the conversation gets compacted automatically, but her saved setup suits her everyday work and she doesn't want to alter it.

The `--autocompact <auto|tokens>` flag sets the auto-compact window for a single session and leaves saved settings unchanged:

```bash
claude --autocompact 500k
```

It accepts the same values as the `/autocompact` command: either `auto` or a token amount such as `500k`. Since the flag doesn't write to her settings, there is nothing to revert afterward. It requires Claude Code v2.1.221 or later.